A request to connect a gateway, AWS role, Google Cloud identity or authorization server to Claude Tag sometimes fails without a stated cause. That kind of failure is most often temporary, so the first step is a single retry, and a failure that keeps returning goes to the Anthropic account team. In the **Federated agent access** dialogs, it appears under one of six wordings: "Couldn't connect the role. Try again.", "Couldn't connect the identity. Try again.", "Couldn't connect the gateway. Try again.", "Couldn't add the gateway to the bundle.", "Couldn't register the authorization server. Try again." or "Couldn't connect the authorization server. Try again."